The SEP review queue is the public list of Model Context Protocol (MCP) proposals, called SEPs, that are waiting for Core Maintainer review. It lives at voting.modelcontextprotocol.io/p/seps, and release managers maintain it under SEP-3398 (Release Cycle Updates), a Process proposal created on 2026-09-17 and accepted on 2026-10-14. Every entry holds a link to the proposal, the sponsoring group and its representative, the named maintainer sponsor once one is assigned, the requested review type, the readiness date, roadmap alignment, and the target review cycle.